An admin reviewing Claude Tag's **Auto-join channels** table, which lists Slack channel name patterns, may find a row that nobody entered through **Add pattern**. Rows have a second origin: channel rules created on the **Channels** tab of the admin settings appear in the table too. The control that creates them there is **Add a channel rule…**.